**Which prompt version a running Claude conversation should get**

The newest thinking in a live Claude API conversation was generated after one particular version of the system prompt and tools. On preserved thinking models like Claude Sonnet 5.6, stepping back to an older version makes that thinking invalid, and deploying a newer version changes the conversation midstream. This applies to any release, possibly including the one that stops your code from editing earlier content. New conversations get the updated values. The version to keep sending a running conversation is the `system` and `tools` of its last successful request.